**How long helper headers are reused, and when they refresh**

By default, Claude Desktop on 3P reuses the headers printed by a `managedMcpServers` entry's `headersHelper` script for 300 seconds, and during a session it runs the script again 60 seconds ahead of expiry. The reuse period is set with `headersHelperTtlSec`, and the early re-run margin with `headersHelperRefreshBufferSec`. That margin should exceed the time the script usually takes, so a helper that typically needs 90 seconds calls for a buffer above 90.